Skipping a builder call is not enough to produce a Claude API request without a mandatory body field in Java. The Anthropic Java SDK treats an unset required body parameter or property as a mistake by default, and the builder fails with an `IllegalStateException` when `build()` runs. To mark the omission as deliberate, call the field's builder method with a special marker value. The technique is limited, since it covers some required parameters and not all of them. The marker is `JsonMissing.of()`, imported from `com.anthropic.core.JsonMissing`:

```java
import com.anthropic.core.JsonMissing;

MessageCreateParams.builder()
    .model(Model.CLAUDE_OPUS_5_6)
    .maxTokens(2048L)
    .messages(JsonMissing.of()) // deliberate omission
    .build();
```